# What a Claude Code PreToolUse hook is given

A hook in Claude Code is a handler that runs automatically at a set point in a session. The `PreToolUse` event fires after Claude has created a tool's parameters and before the call is processed. A command hook reads the event as JSON on stdin.

Besides the input fields common to all hooks, the JSON has three additions: `tool_name`, `tool_input` and `tool_use_id`. The contents of `tool_input` are not fixed. They vary with the tool being called, so a handler that matches several tools reads `tool_name` first.

**Shell commands.** The Bash tool executes shell commands, and its `tool_input` has four fields:

| Field | Type | Meaning |
| :- | :- | :- |
| `command` | string | The command to run, such as `"npm test"` |
| `description` | string | Optional summary of what the command does |
| `timeout` | number | Optional limit in milliseconds |
| `run_in_background` | boolean | Whether the command runs in the background |

A `timeout` larger than the maximum is not rejected. Claude Code lowers it to the maximum.

**Files.** With `Write`, `Edit` and `Read`, `tool_input.file_path` is an absolute path every time. Claude Code resolves `~` and relative paths before any hook runs, which means that a path-matching hook cannot be evaded by spelling the same location with `~` or in relative form.

**MCP tools.** From Claude Code v2.1.274 onward, a call to a tool from an MCP server adds an object named `mcp_server`. It holds the server's `name` and a `source` value recording where the server's definition came from. Possible values include `plugin`, `sdk`, and configuration scopes such as `user` and `project`.